A colleague asks the developer of a language-tutoring app, "What did the prompt say in round four?" The only way she can answer is to start from the original and reapply four diffs in order.

The `/claude-api hillclimb` workflow, which improves a Claude-powered app through rounds of edits scored on a fixed eval, keeps a full copy as well as the diff. After applying a change, each round snapshots the complete post-change artifact into its round directory, `vN/`. The artifact is whatever is being iterated on: the system prompt, a skill file or something else. A skill file, for example, is saved as `vN/skill.md`.

The snapshot sits alongside `vN/change.patch`, which records only what changed. Having both makes every round inspectable on its own, so the tutoring app's fourth version can be opened and read without replaying patches.